An automated job that manages a Claude Console organization's IP allowlist through the beta Admin API doesn't always need a stored key. If the platform that runs the job has an identity provider, a short-lived token can serve instead, an approach known as WIF. Keys that you do keep belong in a secrets manager. Remove the ones that are out of use, and don't overlook older Console Admin API keys that predate your use of these endpoints. For a Claude Enterprise tool whose only task is to look at the list, the right scope is `read:ip_allowlist`.